`configs` is the list of per-tool settings inside the `agent_toolset_20260401` entry of a Claude Managed Agents agent. Each item identifies a tool by `name`. Its sibling `default_config` sets behavior for the toolset as a whole, such as `enabled` and `permission_policy`. This Python entry enables the toolset with an `auto` permission policy and switches off the two web access tools:

```python
{
    "type": "agent_toolset_20260401",
    "default_config": {"enabled": True, "permission_policy": {"type": "auto"}},
    "configs": [
        {"name": "web_fetch", "enabled": False},
        {"name": "web_search", "enabled": False},
    ],
}
```